The configuration loader for a board-game rules assistant sticks an `@` and a date onto every model name, a habit left over from an older Opus release. Its author now wants to compare several newer Opus versions through Claude Models on Google Cloud (Google managed), the offering that Google operates inside Agent Platform.

That suffix step has to go, because the current Opus IDs on Agent Platform are undated:

| Model | ID |
| --- | --- |
| Claude Opus 5.6 | `claude-opus-5-6` |
| Claude Opus 5.5 | `claude-opus-5-5` |
| Claude Opus 5 | `claude-opus-5` |
| Claude Opus 4.8 | `claude-opus-4-8` |
| Claude Opus 4.7 | `claude-opus-4-7` |
| Claude Opus 4.6 | `claude-opus-4-6` |

Each string goes into the SDK's `model` argument unchanged, and the SDK moves it into the endpoint URL. Claude Opus 5.6 has one extra condition: the Google Cloud project needs data sharing turned on or zero data retention approved for that model. Without either, its requests return a 403 error.